A developer upgrading a Ruby event-ticketing bot hears that the SDK now supplies one-value `type` fields and plans to strip `type:` from every request to Claude Managed Agents (beta). The bot writes its requests as plain hashes, and for those the cleanup would be a mistake.

With the SDKs for Claude API version `2026-10-21`, single-member enums on required fields became constants, and Ruby SDK v2 gives `type:` a default when a model instance is built. Requests written as hashes are unchanged and still need their `type`:

```ruby
client.beta.sessions.events.send_(
  session.id,
  events: [{type: "user.message", content: [{type: "text", text: "Hello Claude!"}]}]
)
```

Both the event and its content block keep the key. PHP follows the same rule: requests written as arrays don't change and still need their `'type'`, even though `with()` no longer takes `type` on these classes.